**Which uses of `MessageParam` survive the Python SDK v2 upgrade?**

Our codebase annotates with it, subclasses it once, and constructs it in tests. What needs editing for `anthropic` 2.0.0?

**Answer:** Annotations such as `list[MessageParam]` still work, and plain dict-literal messages need no change. The other two uses fail at runtime. In v2, `anthropic.types.MessageParam` and `anthropic.types.beta.BetaMessageParam` are unions of per-role types, so calling either name raises a `TypeError`. Write a dict:

```python
# Before
message = MessageParam(role="user", content="Hello")

# After
message: MessageParam = {"role": "user", "content": "Hello"}
```

Subclassing either name raises a `TypeError` as well. Base your subclass on the type for the role you need, such as `UserMessageParam`.